**I'm new to Message Batches on the Claude API. What's the curl command to get my results?**

Send a GET request to the batch's `/results` path on `api.anthropic.com`. Set `MESSAGE_BATCH_ID` to the ID of your Message Batch and `ANTHROPIC_API_KEY` to your API key, then run:

```bash
curl https://api.anthropic.com/v1/messages/batches/$MESSAGE_BATCH_ID/results \
    -H 'anthropic-version: 2026-10-21' \
    -H "Authorization: Bearer $ANTHROPIC_API_KEY"
```

The endpoint streams a `.jsonl` file in which each line is a JSON object holding the result of one request in the batch. The lines aren't guaranteed to follow the order of your requests, so use the `custom_id` field, the ID you gave each request, to match results to requests.